A chat user sometimes sends two messages in a row before any reply arrives. An application built on the Claude Messages API can push both into the history as they are, without joining the strings or inserting an assistant turn between them. The API accepts consecutive messages of the same role and merges them into one turn. With the TypeScript SDK:

```typescript
const messages: Anthropic.MessageParam[] = [];
messages.push({ role: "user", content: "Help me build a Python web scraper" });
messages.push({ role: "user", content: "Add support for JavaScript-rendered pages" });
```